**I've got PDFs, some raw text, and a few things already stored as files. What are my options for handing Claude a document?**

The beta Claude Messages API (`POST /v1/messages`) has a content block with `type: "document"`, and its `source` takes one of five forms:

- Base64 PDF: `type: "base64"`, `data`, and `media_type: "application/pdf"`
- Plain text: `type: "text"`, `data`, and `media_type: "text/plain"`
- Content blocks: `type: "content"`, with `content` as a string or an array of text and image blocks
- PDF URL: `type: "url"` and `url`
- File: `type: "file"` and `file_id`

Your raw text, for example, would look like this:

```json
{"type": "document", "source": {"type": "text", "media_type": "text/plain", "data": "Meeting notes"}}
```